**I'm new to OpenShell. When a sandbox's policy blocks a request, the agent gets a 403 with JSON explaining why, right?**

That is what OpenShell's logging docs describe: the HTTP CONNECT proxy answers a denial with an HTTP error (403) and a JSON body that a client or agent can read for the reason. Anthropic's claude-quickstarts openshell-policy project saw different behavior on NVIDIA OpenShell 0.1.2 with the docker driver. Running `curl https://example.com/` from a sandbox with no rule allowing it failed immediately:

```
curl: (7) Failed to connect to example.com port 443
```

The supervisor logged `NET:OPEN [MED] DENIED … [reason:transparent_tcp_policy_denied]`. Because the connection was refused outright, agents got no structured reason for the denial in the response.